# Lab exercise: watch the same delegation from two streams

**Goal.** See what the session stream of Claude Managed Agents (beta) omits about a subagent, using the Python SDK. The SDK sets the `managed-agents-2026-04-01` header on these calls.

**Setup.** Use a multiagent session in which the coordinator has delegated a task to a subagent. Each agent works in its own thread, a separate event stream.

**Part A.** Read the session-level stream, known as the primary thread, and note what it says about the subagent. Expect thread status transitions and cross-thread messages next to the coordinator's trace. It is a condensed view and does not show every subagent tool call.

**Part B.** Find the subagent's thread id, then follow that thread directly.

```python
threads = client.beta.sessions.threads

for t in threads.list(session_id):
    print(t.id, t.status)

for event in threads.events.stream(thread_id, session_id=session_id):
    print(event.type)
    if event.type == "session.thread_status_idle":
        print("stop_reason:", event.stop_reason)
        break
```

The loop leaves on `session.thread_status_idle`. Breaking is half the job: examine `stop_reason` exactly as for the session-level idle event, since idle can mean the thread awaits input or was paused at the session's budget.

**Part C.** Fetch the thread's events without streaming, using `threads.events.list(thread_id, session_id=session_id)`. This call maps to `GET /v1/sessions/{sid}/threads/{tid}/events`, while Part B used `GET /v1/sessions/{sid}/threads/{tid}/stream`. Either endpoint exposes the individual tool calls needed for debugging.

**Part D.** Try the two remaining methods: `threads.retrieve(thread_id, session_id=session_id)` returns one thread, and `threads.archive(thread_id, session_id=session_id)` archives it. Run archive only on a thread whose work is finished.